**The response for my new `wag` credential shows `"aud_tenant": null`. Did I forget something?**

Only if your MCP server requires that value. In Claude Managed Agents, a `wag` credential configures workload authorization grants (in beta, available by request), which let an agent call an MCP server under its own identity. Its `aud_tenant` field is optional and identifies your account on the authorization server, with a value such as `acme-prod`. Set it when the server requires one, typically because you have several accounts on the same server. The server's documentation tells you whether to set it. If you do need it, replace the credential, because `aud_tenant` is immutable.